**Searching tool definitions in memory, per call**

A Claude Messages API request can have its own tool definitions searched on Anthropic's servers. The search happens in memory, call by call, and nothing remains stored once the response is returned. Zero data retention (Legacy ZDR or Enterprise Frontier Safeguards ZDR, in beta) covers this behavior. HIPAA readiness doesn't, so organizations that have it enabled shouldn't send protected health information (PHI) this way. The feature is the tool search tool, `tool_search`.